**Q: I always thought Gamma only made slide decks. Is that all it does? And is it widely used?**

Presentations are only one of its outputs. Gamma is described as an AI design partner for creating presentations, websites, social media and documents. It is one of the businesses in Powered by Claude, the directory on claude.com of companies that use Claude, where it is tagged under Communications, Business intelligence, and Data and analytics. As for scale, Gamma's listing says that over 50 million users create 700,000 presentations and assets daily. That daily figure counts presentations and other assets together.